A QA tester uses Claude Code in auto mode with Claude in Chrome, the browser extension, to click through a login flow. Whenever the site redirected, the `browser_batch` call failed with "Permission denied", and she had to step in.

That symptom was fixed in Claude Code 2.1.275, dated September 17, 2026. In auto mode, a classifier approves calls, and the extension also has its own per-site check. The release changed Claude in Chrome in auto mode to skip the extension's per-site check for calls the classifier has approved, the same way bypass mode does. That change resolved the `browser_batch` "Permission denied" error after a redirect.

The skip applies to classifier-approved calls. If the tester still sees the error, a first step is running `claude --version` to confirm she has 2.1.275 or later.